In Anthropic's privacy-legal plugin, the cold-start interview maps the company's regulatory footprint with three questions. It asks which regulations actually apply, such as GDPR, CCPA/CPRA, HIPAA, FERPA or sector-specific rules. It asks whether there are open regulator inquiries or consent decrees. And it asks where the data physically lives: US only, EU, or multi-region. The list of regulations feeds `/reg-gap-analysis`, which diffs every new regulation against it, and `/use-case-triage`, which uses it to spot the regimes that apply to a new processing activity.